**Q: I always default to a 2×2 for positioning slides. Does the competitive-analysis skill in Anthropic's financial-services repo say when something else works better?**

It does. Step 5 of the skill in anthropics/financial-services pairs five positioning visuals with the situation each suits. The 2×2 matrix is for cases with two dominant competitive factors. A radar (spider) chart handles a multi-factor comparison. A tier diagram fits when competitors cluster naturally into strategic groups. Vertical industries call for a value chain map, and platform markets call for an ecosystem map.

When a 2×2 is the right choice, the skill's `references/frameworks.md` file lists axis pairs by industry.